**Where the small-business plugin records tricky connector parameters**

Some connector calls fail when their parameters are passed the way the tool description seems to suggest, even though the connector is working as designed. Anthropic's small-business plugin collects these cases, for connectors including Gusto, HubSpot, Intuit QuickBooks and Square, so that Claude can look up the required shape before it first calls a given connector. The plugin treats them as connector requirements that are easy to miss, not as defects. The plugin-wide table lives in the anthropics/knowledge-work-plugins repository at `small-business/shared/connector-call-shapes.md`.